**Two jobs today: promote someone to admin of a Claude workspace, and later take them out of it. What do the Python calls look like?**

The Anthropic Python SDK has `members.update` and `members.remove` for these Admin API operations:

```python
import anthropic

client = anthropic.Anthropic()

client.organization.workspaces.members.update(
    "user_01WxYzAbCdEfGhJkMnPqRsTu",
    workspace_id="wrkspc_01JwQvzr7rXLA5AGx3HKfFUJ",
    workspace_role="workspace_admin",
)

client.organization.workspaces.members.remove(
    "user_01WxYzAbCdEfGhJkMnPqRsTu",
    workspace_id="wrkspc_01JwQvzr7rXLA5AGx3HKfFUJ",
)
```

Watch the argument order. Both methods take the user ID positionally and `workspace_id` as a keyword, whereas `members.add` takes the workspace ID positionally and `user_id` as a keyword. You need Admin API credentials, and keys scoped to a single workspace don't work. Organization admins and billing members can't be removed from workspaces while they hold those organization roles.